Mintlify, a documentation and knowledge platform, has two components that run on Claude: an assistant, which answers readers' questions about the docs, and an agent, which drafts and edits pages. Mintlify's Claude Marketplace listing says the result is that readers get clear answers and docs keep up as the product changes. The same listing states that every answer and update stays grounded in the customer's own docs and API specs.